**Seven testing best practices from the plugin-dev command-development skill**

The plugin-dev command-development testing guide in anthropics/claude-plugins-official closes with seven best practices for testing Claude Code slash commands:

1. Test early, test often, validating during development.
2. Automate validation with scripts for repeatable checks.
3. Test edge cases, not just the happy path.
4. Get feedback from others before wide release.
5. Document tests, keeping scenarios for regression testing.
6. Monitor in production for issues after release.
7. Iterate based on real usage data.